Replies to agencies and demand letters written without legal training regularly produce more exposure than the original allegation, according to a warning aimed at non-lawyers in Anthropic's claude-for-legal repository. The warning names three consequences of answering a demand, charge or complaint: statements become admissions in later proceedings, a defense may be given up by accident, and the investigation's privilege may be lost. It appears in the employment-legal plugin's internal-investigation skill.